A real estate chatbot is migrating to a new hosting region with different outbound addresses. The developer intends to swap old addresses for new ones in a single edit, then test by calling the same admin endpoint from a new server.

Both parts of that plan are risky with Claude Platform's IP allowlist Admin API (beta header `admin-ip-allowlist-2026-10-22`). The safe order keeps old and new ranges listed together until the migration ends:

1. Add the new range without dropping the old one.
2. Allow about 15 minutes, then verify that the chatbot and other moving traffic work from the new range.
3. Shift the traffic over.
4. Delete the old range, sending that request from an address that remains listed.

The planned test proves nothing because the allowlist endpoints pick up a change within seconds, while application traffic can take up to 15 minutes.